Chen, a researcher writing analysis code, works in Claude Code on Claude Opus 5.5 with quick responses on. He moves to Claude Opus 4.7 to compare an answer, and the `↯` icon vanishes. He wants to know whether he must set everything up again when he returns.

The icon marks fast mode, a high-speed configuration for supported models at a higher cost per token, and fast mode follows model switches. Switching to most unsupported models, such as Opus 4.7, turns it off. When Chen switches back to a supported Opus model, it comes back on if his saved preference is on:

```
/model claude-opus-5-5
```

The exception is per-session opt-in, a configuration that resets fast mode each session. With that set, he runs `/fast` to turn fast mode on again.